**Q: When my MCP client gets the OAuth redirect back with a code, what issuer checks am I on the hook for?**

The 2026-07-28 Model Context Protocol (MCP) revision set these rules in SEP-2468. Authorization servers SHOULD include the `iss` (issuer) parameter in authorization responses, per RFC 9207. On the client side there are three obligations:

- If `iss` is present, the client MUST validate it against the issuer it recorded, before redeeming the authorization code.
- If `iss` is missing and the authorization server advertises support for it, the client MUST reject the response.
- The client MUST NOT use authorization server metadata whose `issuer` differs from the issuer identifier used to look that metadata up.